# Briefing: Google Tag Manager Skills by PaidSync.ai

**What it is.** Google Tag Manager Skills by PaidSync.ai is a plugin in the Claude marketplace. PaidSync made it, and the marketplace files it under two categories, Marketing and APIs. Its developer tier is Verified, a label given to plugins from developers whose identity Anthropic has verified.

**What it covers.** The plugin's subject is the Google Tag Manager container, which holds tags, the triggers those tags fire on, and variables. PaidSync's listing names six jobs, and each corresponds to one of the six included skills:

| Job | Skill |
|---|---|
| Container audit | `gtm-container-audit` |
| Conversion tags check | `gtm-conversion-tags-check` |
| Consent mode check | `gtm-consent-mode-check` |
| Tag build | `gtm-tag-build` |
| Publish review with rollback | `gtm-publish-review` |
| Cleanup of unused tags, triggers and variables | `gtm-cleanup` |

**How it reaches a container.** There are two routes. A user can work from an export of the container, or can work live through the PaidSync connector that comes bundled with the plugin. That connector connects to `mcp.paidsync.ai`.

**Who approves changes.** According to PaidSync's listing, the skills ask for the user's approval before any change. This statement is the developer's own description of how the plugin behaves. The Verified tier speaks to a separate matter, namely that Anthropic has verified who the developer is.